# Case study: scoping a Linked billing pilot for a translation service

A translation service wants five friendly customers to try Linked billing, the Claude API beta in which customers pay for a product's Claude usage through their own Claude organization. The engineering lead checks four things.

**How the company pays Anthropic.** It buys prepaid credits directly, which qualifies, as invoiced billing would. Had its API usage been billed through a cloud marketplace, the pilot would have ended there, since such an organization can't bill customers with Linked billing.

**Which models the product calls.** Drafts run on `claude-haiku-4-5-20251001` and final passes on `claude-sonnet-4-6`. Both are supported. The lead also records the other supported options:

- Haiku: `claude-haiku-5-5`
- Sonnet: `claude-sonnet-5`, `claude-sonnet-5-5`, `claude-sonnet-5-6`
- Opus: `claude-opus-4-5-20251101`, `claude-opus-4-6`, `claude-opus-4-7`, `claude-opus-4-8`, `claude-opus-5`, `claude-opus-5-5`, `claude-opus-5-6`
- Fable: `claude-fable-5`, `claude-fable-5-1`, `claude-fable-5-2`
- Mythos: `claude-mythos-preview`, `claude-mythos-5`, `claude-mythos-5-1`, `claude-mythos-5-2`

**Which traffic changes.** Requests that send `billing_policy` have to include the beta header `user-profiles-billing-2026-10-01`. The nightly quality checks send no `billing_policy`, so they need no such header and their code stays as it is.

**Who can link.** The product's OAuth app, its registration in the Claude Console, begins in testing like every new app. In that state, linking is open only to people on the app's **Test users** list. The lead collects the contact who will link at each pilot customer and adds those people to the list. Anyone else has to wait until the app is live.